At a used-car dealership, an assistant pulls auction prices through a tool that needs a few minutes. The prices finish at the moment a salesperson types "only hatchbacks, please". Both have to reach Claude, and the developer's first draft puts the typed sentence at the top because it reads like a chat.

The assistant uses async tools on the Claude Messages API, where a slow call first gets a `tool_result` with `status: "running"` and later a second `tool_result` for the same call with the outcome. When tool results and new user text travel in one `user` message, the order is the reverse of that draft:

1. The `tool_result` blocks, including the late auction result.
2. The salesperson's text.

In Anthropic's sample Python loop, the place to enforce this is `add_results`: keep the text stored separately and let that function assemble each `user` message.